Only two models can advise an executor running on Claude Fable 5.2: Claude Fable 5.2 itself and Claude Mythos 5.2. An application that upgrades its executor from Claude Fable 5.1 and leaves a different advisor configured runs into one of the breaking changes of Claude Fable 5.2. The value to update is the `model` of the advisor in the advisor tool, and its two valid choices for this executor are `claude-fable-5-2` and `claude-mythos-5-2`.